# Review comments on a runbook for replaced Claude Desktop policies

The draft below covers devices where a `policyHelper` supplies the Claude Code managed settings and Claude Desktop reports that its policy was replaced.

> 1. Get the computer name from the `desktop_local_policy_check_failed` event.
> 2. Turn on merging so that the helper's output combines with the Claude Desktop values.
> 3. If the message stays, keep adding limits to the helper.
> 4. Treat SSH and WSL sessions as covered by the on-device check.

**Step 1.** The event has no device name. Rewrite the step: identify the user from the event's user attribution attributes, then ask that user which device is involved.

**Step 2.** This won't work. Claude Code never merges Claude Desktop's values with a helper's output. The helper has to return the limits itself, so add the ones that the Code session message or the Claude Desktop warning names. Please add a caution too: everything that the helper returns also governs Claude Code in the terminal and in IDEs on that device.

**Step 3.** Add a version check. A Claude Desktop release earlier than 19.56994.0 reports a replaced policy any time a helper supplies the managed settings, including in sessions over SSH and in WSL. When the helper already returns every limit and the message still appears, the action is to update to 19.56994.0 or later.

**Step 4.** Remove this assumption. The on-device check doesn't cover these sessions. A session over SSH is handled by the policy status check on the remote host, and a Code session in WSL is handled by the policy status check in WSL.